The Insert metric in Claude for M365 for Outlook counts presses of Insert on an email draft that Claude wrote, and it goes to Anthropic. From fixed sets of values, it says whether the email being written is HTML or plain text, or that Outlook didn't say, and which Office call put the text in or was refused. It also gives, in broad ranges, how long before the press Outlook last reported that another item was open, or that it hasn't since the add-in loaded. In classic Outlook for Windows, it adds the range of Office's build number. Usage events and traces exclude these labels but include Office's version.